Objects are arriving in an energy company's S3 bucket from its internal report-summarizing tool, and an analyst wants to open them to reread old conversations. She can't make sense of any of them, and she wonders whether she is missing a permission, since her company owns the bucket.

Those objects are Sealed Safety Data, part of Enterprise Frontier Safeguards (EFS), a beta feature on Claude Platform on AWS. Sealed Safety Data consists of prompts, responses, and model reasoning, encrypted in Anthropic's format. Your team can't read it, even when it sits in your own bucket.

The workspace's **Sealed Safety Data storage** setting, on the Data retention page of the Claude Console, controls where Anthropic sends this data. For material that people on her team can read, the analyst needs the other setting, **Safety Case and Transcript storage**, which sets the destination for Transcripts and Safety Cases. EFS setup selects your bucket under both.